Freelancers use an invoicing assistant that keeps their bank details in the conversation while Claude reads comments that anyone with an invoice link can leave. The developer now wants Claude to open links found in those comments.

That capability is the web fetch tool on the Claude API, and this setup is the one it carries a warning about. When Claude processes untrusted input alongside sensitive data, enabling web fetch poses a data exfiltration risk, meaning the data could be carried out of the conversation. The tool should be used only in trusted environments or with non-sensitive data.

Built-in limits on which URLs can be fetched lower the risk without removing it. One option is to disable web fetch entirely, which on the Messages API means leaving the `web_fetch` tool out of `tools`. The `max_uses`, `allowed_domains` and `url_sources` parameters offer narrower controls.